In a TypeScript project that automates a desktop music-notation editor, the developer wants one place to count every action. He overrides `execute` on his driver, annotates both arguments as `any`, and the team's linter rejects the change.

The Claude TypeScript SDK has proper types for this. In a subclass of `BetaAbstractComputerToolset20260801`, the beta class for the computer use tool, an `execute` override types `name` as `BetaComputerMemberName` and `input` as `BetaComputerMemberInput`. Both come from the resources module:

```typescript
import type {
  BetaComputerMemberInput,
  BetaComputerMemberName
} from "@anthropic-ai/sdk/resources/beta";
```

The class itself is imported from a different path, `@anthropic-ai/sdk/helpers/beta/toolsets`. The override has a side effect too: it counts as implementing `type`, `key` and `hold_key`, so the constructor raises a configuration error unless he passes a `confirm` callable or turns those tools off with `configs`.